Reviewing misrouted tickets often reveals patterns rather than random errors. A team whose classifier runs on `claude-haiku-5-5` might notice hints mistaken for other intents, complaints labeled by their tone, and multi-topic messages filed under a side issue. Patterns specific to that team's own customers might show up as well. The remedy to consider is the same in each case: put an example or a direct instruction in the prompt describing the intended treatment. This practice is called accounting for expected edge cases in Claude ticket routing.